Skipping remote sessions that have been quiet since an earlier check became possible in the Compliance API on December 3, 2026. A caller supplies a point in time, and the remote session list returns only the sessions with activity since then. Two pieces produce this result: a filter, which is `updated_at.gt` or `updated_at.gte`, and the ordering `order_by=updated_at`. In this example, `<last_check>` is a placeholder for the caller's time value:

```text
order_by=updated_at&updated_at.gt=<last_check>
```